In Tribe AI's Brand Voice plugin for Claude Cowork, the guideline-generation skill gives priority to a discovery report, the structured output of the plugin's discover-brand skill. When such a report is provided, Claude is told to use it as the primary input, since the materials it lists are already triaged and ranked. Claude is to extract the report's pre-triaged sources, conflicts and gaps, and to supplement them with additional analysis as needed.